**I maintain the MCP server, and a colleague owns the auth server. Once Claude Managed Agents starts calling us through these workload grants, do I need separate token validation logic on my side?**

No separate logic is needed. A workload authorization grant is a short-lived JWT that Anthropic sends to the authorization server's token endpoint, so the grant-specific verification is your colleague's job. That server exchanges the grant for a bearer access token whose audience is restricted to the `resource` value. Your MCP server validates that access token exactly as it validates any other. The grants feature of Claude Managed Agents is in beta and available by request.